`org_claude_code_managed_settings_assignments_updated` is an activity type in the Claude Compliance API (`GET /v1/compliance/activities`). It records that the organization's group-based assignment list for Claude Code managed settings was replaced. The assignment list has two parts: a ranked mapping of user groups to settings profiles, and an optional catch-all profile for users who belong to none of the listed groups. The response object is `OrgClaudeCodeManagedSettingsAssignmentsUpdated`.